**Seeing the chats that particular users created**

To get chat metadata for named users instead of a whole organization, a Claude API caller works with creation time. The sort stays at its default, creation order, and a time window is either set through `created_at.*` filters or left off entirely. The users themselves go in the `user_ids[]` query parameter of the compliance endpoint `GET /v1/compliance/apps/chats`.

```http
GET /v1/compliance/apps/chats?user_ids[]={user_id_1}&user_ids[]={user_id_2}&order_by=created_at
```